The system prompt for a restaurant staff-scheduling agent contains a long paragraph coaching the model on how to phrase good questions for a more capable model. The developer wonders whether the wording matters.

In Claude's advisor tool, which is in beta (header `advisor-tool-2026-03-01`), the working model, called the executor, never composes a question. When it calls the advisor, its `server_tool_use` block has `name: "advisor"` and an empty `input`. The work is divided: the executor signals timing, deciding when to call just as it does for any other tool, and the server supplies context by handing the advisor model the executor's transcript as quoted context.

That transcript includes the system prompt, tool definitions, earlier turns, tool results and the executor's text so far in the turn. The paragraph about phrasing questions describes a field that stays empty, so the developer can remove it.